**Every field starting with `distinct_` is an estimate over a date range, right? So I should footnote our "Design projects created" figure as approximate?**

Not that one. In the List User Activity response (`GET /v1/organizations/analytics/users`, Claude Enterprise, `read:analytics` scope), creation counts are exact in date-range mode. Examples are `design_metrics.distinct_projects_created_count` for Claude Design projects and `chat_cowork_unified_metrics.chat.distinct_artifacts_created_count` for artifacts created in chat while Chat and Cowork unified (Cowork's features inside claude.ai chat) was on. The reason is that a creation belongs to exactly one day. Per-day counts never overlap, so their sum over the window equals the exact number of distinct creations in it.